OpenTelemetry (OTEL) logging for Cowork and Claude Code streams per-event telemetry, as activity occurs, to infrastructure that you run. Anthropic's Compliance API overlaps with it but meets a different need: its session endpoints retrieve retained per-session transcripts from Anthropic after the fact. OTEL is also able to capture prompts and responses. For retrieving the content of Cowork and Claude Code sessions, however, Anthropic recommends the Compliance API.